**Lab exercise: build a tool list up from zero (Claude Managed Agents beta, Python)**

The goal is an agent that drafts replies to support tickets and holds nothing beyond what that job needs.

**Step 1. Switch the built-ins off.** Left alone, `agent_toolset_20260401` enables all eight built-in tools. Start from none:

```python
toolset = {
    "type": "agent_toolset_20260401",
    "default_config": {
        "enabled": False,
        "permission_policy": {"type": "always_ask"},
    },
    "configs": [],
}
```

The permission policy in `default_config` is a fallback. A tool you enable later without its own policy uses `always_ask`.

**Step 2. Add three tools by name.** The draft needs `read` and `write`, and the help center needs `web_fetch`:

```python
toolset["configs"] = [
    {"name": "read", "enabled": True,
     "permission_policy": {"type": "always_allow"}},
    {"name": "write", "enabled": True,
     "permission_policy": {"type": "auto"}},
    {"name": "web_fetch", "enabled": True,
     "allowed_domains": ["help.example.com"],
     "permission_policy": {"type": "auto"}},
]
```

Under `auto`, the server allows, denies or pauses each call. That suffices for `write` and `web_fetch`, because a ticket could lead the agent only to alter sandbox files or open help center pages.

**Step 3. Add a custom tool.** It sits beside the toolset in the same array:

```python
tools = [
    toolset,
    {
        "type": "custom",
        "name": "lookup_order",
        "description": "Look up one order by its ID. Returns the status, the items, and the delivery date.",
        "input_schema": {
            "type": "object",
            "properties": {"order_id": {"type": "string"}},
            "required": ["order_id"],
        },
    },
]
```

Your application runs this tool, so it must validate every call's input and limit what the tool can touch.

**Extension.** If the agent later gets an MCP toolset, repeat step 1 for it. It too begins with every tool on, so set its `default_config.enabled` to `False` and enable tools by name.